**Q: Which endpoints does `cma-dispatcher` serve, and do I need a credential to health-check it?**

A: The health check needs none. `cma-dispatcher` (anthropics/anthropic-cli) serves HTTPS, on `:8443` by default, and matches routes by exact path and exact method. `GET /healthz` is unauthenticated and answers 200.

`GET /work-item`, which sandbox pods call to collect a CMA session's work, is authenticated according to `-claim-mode`. The claim path (`sandbox_claim`) uses a service-account token verified by a Kubernetes TokenReview, and the direct path (`direct`) uses a per-sandbox nonce. On either path, the dispatcher resolves the caller to a pod UID, and nothing but that UID selects the work item, so a caller can't choose an item by naming it.